Nine episodes take a Zoom Team Chat developer from setting up and sending messages through to integrating with the Zoom Workplace App. Along the way they cover handling events, slash commands, Markdown and emojis, reactions and interactive messages, threaded replies, searching messages via API, and scheduling messages. Together they make up Zoom's official Node.js tutorial series, which the partner-built Zoom plugin's `samples.md` reference describes under its repository name, chatbot-nodejs-quickstart.